**Arguments and return values of `Environments.New` (Claude Managed Agents, Go)**

*Coming from scripting languages. What do I pass to create a Managed Agents environment in Go, and how do I get its ID back?*

`client.Beta.Environments.New` takes two arguments: a context and an `anthropic.BetaEnvironmentNewParams` holding `Name` and `Config`. It returns the environment and an error. Check the error first, then read `environment.ID`, which has the form `env_...`.

```go
ctx := context.Background()

environment, err := client.Beta.Environments.New(ctx, anthropic.BetaEnvironmentNewParams{
    Name: "report-builder-env",
    Config: anthropic.BetaEnvironmentNewParamsConfigUnion{
        OfCloud: &anthropic.BetaCloudConfigParams{
            Networking: anthropic.BetaCloudConfigParamsNetworkingUnion{
                OfLimited: &anthropic.BetaLimitedNetworkParams{
                    AllowPackageManagers: anthropic.Bool(true),
                },
            },
        },
    },
})
if err != nil {
    panic(err)
}
fmt.Println(environment.ID) // env_...
```

In production, run this during setup and keep it out of the request path.